**Q: I'm new to Claude Managed Agents. There seem to be two ways to find out what my agent is doing in a session. Which one should I start with?**

It depends on how long the task runs and whether you can keep a connection open. A session is one run of your agent, and it produces events such as messages, tool calls, and status changes.

Streaming, with `client.beta.sessions.events.stream` in the Python SDK, is the right pick when you want live progress on something the agent will spend more than a few seconds on. Polling, with `client.beta.sessions.events.list`, does the same job by fetching the events repeatedly. Choose polling for shorter tasks, or for production code where you don't want a long-lived HTTP connection.